"Where's the signup button?" asks a developer at a museum-ticketing company who wants to run visitor-help agents on the company's own infrastructure. She has heard that a colleague's group already does so.

What she is after is self-hosted Claude Managed Agents, and access to it is requested. The request goes to the company's Anthropic account team.

She may not need to make one. Someone who belongs to a Claude Console organization that already has access can get in through that organization:

1. Sign in to the Claude Console at https://platform.claude.com.
2. Switch to the organization that has access.

If her colleague's organization has access and she is a member of it, those two steps apply. Otherwise, the account team is the place to ask.